Invitations to law firms can go out from a user's connected mail tool, with Outlook given as an example, provided the user approves it. They can also be sent through Lumnia instead. Both options belong to the Lumnia plugin in the Claude marketplace, whose listing adds that confirming the engagement is a step the user takes in Lumnia.